AgentPhone, a phone connector in the Claude marketplace, is described in its listing as built for two-way conversation. The listing contrasts it with traditional telephony APIs, which it says are built for one-way alerts and OTP (one-time password) codes. With AgentPhone, according to the listing, an agent can read an incoming text thread or handle a live call, understand what is being said and respond in context, just like a person would.